Teams whose workflows move from one application to another are the ones for whom Office agents (Claude across apps) deserves consideration, since it allows Claude to work across applications. Carrying context forward from one Claude Cowork session to the next is a different capability, named memory, and how much persistent context is appropriate should be judged against the organization's data policies. Anthropic frames both as governance decisions for admins scaling Claude Cowork.